**Which folders do I grab when moving someone's Claude Desktop (3P) data to a new device by copying?**

For Claude Desktop on third-party (3P), copy these to identical paths:

* The application-data directory, minus its excluded files, such as any `reset-app-data` file
* The Claude files folder: `~/Claude/`, or `~/Documents/Claude/` on legacy installs. If the user changed it, copy both the current and the previous folder.
* `~/.claude/` and `~/.claude.json`
* From version 20.24353.0, any `Claude/Projects` folder the app created inside an `allowedWorkspaceFolders` folder
* The folders and repositories behind projects, scheduled tasks, and Code sessions

On Windows, pick a copy tool that handles paths beyond 260 characters. Full conversations are in this data, so encrypt any intermediate copy, limit who can access it, and delete it afterward.